Connecting a new tool, granting another GitHub repository, and reviewing which credentials Claude holds and where it may use them all begin in the same spot in Claude Tag, the Slack product for Team and Enterprise plans. A tool is connected by clicking **Add**, and extra repositories are granted by opening the **GitHub** page. The starting point for both is the **Claude's connectors** tab, found under **Claude's access** at `claude.ai/admin-settings/claude-tag`.